Nervous about touching a shared workspace, a new hire at a solar-installation firm has two definition files for a permit-checklist agent and wants to know what syncing them would do.

The `ant` CLI for Claude Managed Agents offers a preview and then a prompted apply:

```sh
ant apply --dry-run -v agents/permit-check.md environments/permits.yaml
ant apply agents/permit-check.md environments/permits.yaml
```

The first command prints the full plan, every field included, and changes nothing. The second asks before it creates anything, and running it again after an edit updates the resources.

Each file is named individually for a reason. Given `.` or a directory, `ant apply` walks it and also creates whatever else looks like a resource, including files nobody reviewed. If the firm's repository held a Claude Code plugin, its `agents/*.md` and `skills/*/SKILL.md` files would be picked up that way.